**Three further triggers in the advisor timing block**

The suggested timing block for the advisor tool (`advisor_20260301`, beta, Claude Messages API) lists three occasions beyond the early call when a coding executor should consult the stronger advisor model:

- It is stuck: errors recur, the approach is not converging, or results don't fit.
- It is considering a change of approach.
- It believes the task is complete.

Ahead of the completion call, the executor writes the file, saves the result or commits the change. The advisor call takes time, and only durable work persists if the session ends during it.